**Q: Power Digital was already a Snowflake customer, so what did it actually get out of buying through Claude Marketplace?**

Speed, mainly, by Anthropic's account. Power Digital, a marketing agency and a Snowflake customer for five years, expanded its Snowflake commitment through Claude Marketplace in 2026. Because the spend came from an already approved budget, its existing Anthropic commitment, its teams could scale their Snowflake usage quickly. John Saunders, Senior Vice President, Innovation at Power Digital, noted that the company manages hundreds of tools. He said: "Claude Marketplace let us bring Snowflake, which holds our clients' data, into the same Anthropic commitment. By the time we asked, the contract was already being drawn up."